**Q: A coworker told me the Go LSP plugin for Claude Code is only for jumping around code, with nothing for analysis or security. Is that right?**

No, your coworker has only part of the list. The marketplace listing for Go LSP (gopls), the plugin that brings the official Go language server into Claude Code, names six key features:

- jump-to-definition
- find references
- comprehensive autocompletion
- static code analysis
- vulnerability checking
- modernization suggestions

Only the first two concern moving around a codebase. Static code analysis and vulnerability checking are both listed as key features of the plugin, alongside autocompletion and suggestions for modernizing Go code.